Text in a Word document can be divided among several `<w:r>` run elements, so an edit starts by checking how the target words are stored. A grep of `word/document.xml` shows the split. After that, a script locates the nodes through `get_node`, applies the batch's changes and ends with `doc.save()`. Claude repeats this pair of actions for each batch under the redlining workflow of the docx skill, which is part of the resume-generator demo in the anthropics/claude-agent-sdk-demos repository.